**Q: My understanding is that the Engineering plugin's tech-debt skill gives slow development as the risk of old libraries. Correct?**

That is the wrong pairing. Slow development, together with bugs, is the risk that the skill lists for code debt. Old libraries fall under a different category, dependency debt, and the risk listed for that category is security vulnerabilities, written as "Security vulns" in the skill's table. Dependency debt has two examples: outdated libraries and unmaintained dependencies. The tech-debt skill is part of the Engineering plugin in Anthropic's anthropics/knowledge-work-plugins repository, and dependency debt is one of its six categories, alongside code, architecture, test, documentation and infrastructure debt.